A silent thread is usually a sign of work in progress, because blocked work is usually reported in a message. When a fresh reply does appear, it deserves attention: it holds the completed work, a problem that needs outside help, or a question, and a question leaves Claude waiting until it is answered. This is how Claude Tag uses new replies while carrying out a task delegated in a workspace.